An orchard's harvest-tracking MCP server is reached from Claude Enterprise through an MCP tunnel, and its developer is verifying the connection after adding a forward proxy. The log filter returns a phrase about capacity alongside the expected sign-in messages. Can it be ignored?

It can't. When you verify the tunnel, an `at capacity` line in the log of the tunnel client (the component that connects to Anthropic) means the output differs from a passing result. A pass contains no such line, even when `relay authenticated` lines with the route names are present. The rule is identical on Helm and Docker Compose, and both log commands end in the same filter:

```bash
grep -E "relay authenticated|at capacity"
```

The developer should find the matching case in the "Check the connection" troubleshooting guidance, and then test the tunnel with a tool call.